After each test run, a library's Claude reading-recommendation assistant leaves behind a grader's comment, a timing and a chat log. The developer glued all three into a single notes string.

A hillclimb `RepResult` (one repeated run in `state.json`, schema v2) has a separate optional field for each. `explanation` is keyed by metric id and holds the judge's rationale for that metric as a string. `perf` is keyed by perf field id, such as `latency_s` or `out_tokens`, and holds numbers. `transcript` is a `Turn[]`, where each turn has a `role` and `content`.

```json
{
  "scores": { "relevance": 8 },
  "explanation": { "relevance": "All three books match the stated mood." },
  "perf": { "latency_s": 3.2, "out_tokens": 240 },
  "transcript": [
    { "role": "user", "content": "A cozy mystery, please." },
    { "role": "assistant", "content": "Here are three picks..." }
  ]
}
```